After looking up the tide for a customer, a kayak-rental backend has two things to tell its agent: the lookup's result and a new standing rule about wind. The Python code sends them as two separate requests, and the developer would like one.

In the Python SDK, Claude Managed Agents events go through `client.beta.sessions.events.send`, which corresponds to `POST /v1/sessions/{id}/events`. The session ID comes first, and `events` is a list that can hold several events:

```python
client.beta.sessions.events.send(
    session.id,
    events=[
        tide_result_event,  # the app's user.custom_tool_result event
        {
            "type": "system.message",
            "content": [
                {"type": "text", "text": "Offer only sheltered-bay routes today."},
            ],
        },
    ],
)
```

Order matters here. While the session is idle with `stop_reason: requires_action`, a `system.message` is accepted when it trails a tool result event in the same request, and it is rejected if sent alone. The agent's primary model must also support `system.message`, as Claude Opus 4.8 does.